The automatic pause option in Claude Managed Agents risk detection affects what can follow a resume. While it is on, the next check can pause an agent again after an administrator has clicked **Resume** and confirmed with **Resume agent**. A pause stops the agent's running sessions, blocks new ones and ends the sandboxes of all its sessions, which resuming doesn't bring back.